Transform or reject: those are the two ways Claude SDK helpers handle a schema derived from a type in your language for structured outputs (schema-following JSON from Claude).

- Transformed: TypeScript through `zodOutputFormat()`, C# through the generic `Create<T>()` overload, Go when a struct is the schema (in beta), and PHP through a class implementing `StructuredOutputModel`.
- Not transformed: Java, where local validation refuses constraints that the API does not support.

A team that shares data shapes across these languages should expect the rejecting behavior only from the Java builder method, `outputConfig()`.